**`parent_organization_centralized_management_unenrolled`**

The Claude Compliance API records this activity type when a parent organization was unenrolled from centralized management. It is returned in the activity feed at `GET /v1/compliance/activities`. The `parent_organization_id` string identifies the parent organization that was unenrolled. An optional `members` array of objects lists the members whose parent-organization roles were revoked at unenrollment.